**Annotation types in `/pdf-viewer:annotate`, compared**

The `/pdf-viewer:annotate` command of the PDF Viewer plugin (in Anthropic's repository anthropics/knowledge-work-plugins) lists five families of annotation that Claude can add to a PDF.

| Family | Types | Remarks |
|---|---|---|
| Text markup | `highlight_text`, highlight, underline, strikethrough | `highlight_text` finds the text automatically and is preferred |
| Comments | note, freetext | A note is sticky, and freetext is visible on the page |
| Shapes | rectangle, circle, line | Three shapes are listed |
| Stamps | any label | Examples are APPROVED, DRAFT, CONFIDENTIAL and REVIEWED |
| Images | signatures, initials, logos | The command points to `/pdf-viewer:sign` |

Text markup is the one family in which the command states a preference. There are two ways to say where markup on text belongs: specifying `rects` manually, or using `highlight_text`. The command advises the second, giving as its reason that `highlight_text` works out the coordinates automatically.

The two comment types differ in how they appear. A note is a sticky note, whereas freetext is text that shows on the page itself. Stamps are not confined to a fixed vocabulary, since the four listed labels are examples and any label is allowed. For a signature, a set of initials or a logo, the annotate command sends the reader to the plugin's `/pdf-viewer:sign` command.